**When caching, not effort, explains the cost gap**

A level can look expensive in a Claude API test merely because its cache was invalidated or its requests ran in a different sequence. Switching top-level `output_config.effort` inside a live session causes the first problem, and interleaving levels or shuffling requests causes the second. Opening a separate session per level, then finishing all sample requests at that level in a fixed order before moving on, addresses both. These are the two cache precautions of an effort sweep.